Kenji, a technical writer who builds a static site with Claude Code on Linux, sees a command that worked yesterday fail with `Read-only file system`. The only change is that he ran `/sandbox` this morning. He starts guessing at disk problems and file permissions.

`/sandbox` turns on Bash sandboxing, which has the operating system limit Claude's shell commands while they run. When a command fails after Bash sandboxing is enabled, the recommended move is to take its error message and look it up on the "Troubleshoot Bash sandboxing" page of the Claude Code docs.

Kenji's message matches what a blocked write produces. For example, `touch ~/notes.txt` run from a project in `~/my-app` fails with `Read-only file system` on Linux and WSL2, or `Operation not permitted` on macOS, because the home folder is outside the folders that sandboxed commands can write to.